**We sent nothing at all. The thread was `running`, then went idle with `retries_exhausted` while scripts were still open. How, and are the ones waiting on us protected?**

Input from you isn't required for this. In a Claude Managed Agents (beta) session with async tools, the server can resume its work on a `running` thread, and an `exhausted` error from outside a model request can come after it does. That error is a `session.error` event whose `retry_status` has the type `exhausted`. The idle event then has `retries_exhausted` although scripts are open.

Scripts that wait on you get no protection here. When the thread next runs, the server ends every open script, those included, and it closes their open calls.